**Handing Go tools over for automatic execution**

Once tools exist as Go values, they can be run by the Claude Go SDK rather than a hand-written loop. The tools are collected in a slice and passed ahead of the request parameters, and a `for message, err := range runner.All(ctx)` loop then reads each message, testing the error each time. The constructor for this beta tool runner is `client.Beta.Messages.NewToolRunner`.

```go
params := anthropic.BetaToolRunnerParams{
	BetaMessageNewParams: anthropic.BetaMessageNewParams{
		Model:     anthropic.ModelClaudeOpus5_6,
		MaxTokens: 1024,
		Messages: []anthropic.BetaMessageParam{
			anthropic.NewBetaUserMessage(anthropic.NewBetaTextBlock("How warm is it in Oslo?")),
		},
	},
}

// Both tools were built with toolrunner.NewBetaToolFromJSONSchema.
runner := client.Beta.Messages.NewToolRunner(
	[]anthropic.BetaTool{getWeather, calculateSum},
	params,
)

for message, err := range runner.All(ctx) {
	if err != nil {
		log.Fatal(err)
	}
	fmt.Println(message)
}
```